With the season over, a youth soccer organizer wants the roster panel on his phone to stop reaching his connected app, without throwing the panel away. For a custom widget in Claude for Android (in beta on Pro, Max, and Ultra), access to Claude or a connected app can be taken back:

1. Open the widget's page.
2. Tap the menu at the top, then "Permissions."
3. Turn off the switch.

The widget pauses until he taps "Allow" again. Because his widget uses a connected app, the Claude app asks first, since the widget's saved data is deleted. The same applies to a widget that uses a scheduled task's data. A website's access works differently: to take that back, he deletes the widget.